**Q: Ruby + Claude tool runner. Streaming method and event classes?**

The method is `each_streaming`, called on a runner from the beta `client.beta.messages.tool_runner(...)`, the helper that runs your tools when Claude calls them. It yields a stream per turn, and you call `each` on that stream for events. Two event classes to match are `Anthropic::Streaming::TextEvent`, where you read `event.text`, and `Anthropic::Streaming::InputJsonEvent`, where you read `event.partial_json`. `CalculateSum` is a tool class you define.

```ruby
client = Anthropic::Client.new

runner = client.beta.messages.tool_runner(
  model: Anthropic::Model::CLAUDE_OPUS_5_6,
  max_tokens: 1024,
  tools: [CalculateSum.new],
  messages: [{role: "user", content: "What is 15 + 27?"}]
)

runner.each_streaming do |stream|
  stream.each do |event|
    case event
    when Anthropic::Streaming::TextEvent
      print event.text
    when Anthropic::Streaming::InputJsonEvent
      print event.partial_json
    end
  end
  puts
end
```